`/reload-plugins` is one of two ways to bring Claude Code mods back after a crash-triggered unload. Mods are plugins that run code inside Claude Code, and installed mods run on a worker thread. When that thread crashes three times, Claude Code can unload every mod that isn't built in, the organization's own included. Those mods don't return by themselves during the session. They stay off until the user runs `/reload-plugins` or, as the other option, starts a new session.